`Anthropic::GoogleCloudClient.new` builds the Ruby client for Claude Models on Google Cloud (Anthropic managed), and it needs the `googleauth` gem installed next to the SDK:

```bash
gem install anthropic googleauth
```
```ruby
client = Anthropic::GoogleCloudClient.new
```

PHP follows the same pattern, with `google/auth` as the companion package:

```bash
composer require anthropic-ai/sdk google/auth
```
```php
use Anthropic\GoogleCloud\Client;

$client = new Client();
```

Both clients are in beta and call the Claude API that Anthropic operates, by way of a Google Cloud project.